**Q: CloudTrail shows `InvalidIdentityToken` on `AssumeRoleWithWebIdentity` for our Claude Tag federated role. I registered the OIDC provider as `https://identity.anthropic.com`. Isn't the host enough?**

No. For an AWS role connected through Claude Tag's federated agent access, the IAM OIDC identity provider's URL has to include the `/agents` path and match this value exactly:

```
https://identity.anthropic.com/agents
```

AWS displays the URL without `https://`, so seeing `identity.anthropic.com/agents` in the AWS console is correct. The bare host you entered is missing the path.

The second setting to confirm for `InvalidIdentityToken` is the provider's audience list, which must include `sts.amazonaws.com`. Check it as well once the URL is fixed.